**Expressions that read computed values after the string-to-object change**

Some attributes cannot be set in a configuration, so when their type went from string to object, only the expressions reading them needed edits. That group is `attachment` on `anthropic_external_key`, `state.disabled.reason` on `anthropic_beta_telemetry_destination` and `paused_reason.error.error` on `anthropic_beta_deployment`. Data sources were touched too: `limits.source` on `anthropic_workspace_rate_limits` and `source` on the RBAC role data sources are two examples. The conversion happened in release 0.2.0 of the Anthropic Terraform provider.